The person who looks after a plant's CAD library worries that a quote built from an existing part's model will end up writing changes into the original.

Path B of the rfq-to-quote skill, in the Claude for Manufacturing plugin, adapts a prior part's model on a copy and checks the work in a fixed order. Claude saves the prior model as a new document with this name pattern:

```
<inquiry>_L<line>_<part>_R<rev>
```

Before the first write, it confirms that the new document is the active one. An integrity check comes next, confirming that the copy lists exactly what the prior model held. Claude then applies the parameters, verifies the regeneration, reads the result back and runs the integrity check again. Last, it confirms that the prior model's version did not move. The open, save-as-new and untouched-check calls have not been run through the connector, which Claude says at Gate 3, the estimator's review.